Amara spent twenty minutes with her debugging agent narrowing a crash down to one file and one error message. The agent then handed the fix to a helper, and the helper behaved as if it had never heard of either.

In the Claude Agent SDK, only a fork, a subagent that copies the conversation so far, inherits the parent conversation. Any other subagent starts without it. File paths, error messages and decisions that such a subagent needs have to be included in the Agent tool's prompt string, the message that Claude writes when delegating. Amara can ask for that in her request:

```text
Use the bug-fixer agent. Include in its prompt the path src/cart/totals.ts,
the error "total is undefined", and our decision to keep the public API unchanged.
```